Generating leads, answering inbound inquiries and writing proposals were the growth tasks that roughly a third of owners named when they told Anthropic what Claude should handle next. Having day-to-day reporting done for them was another common wish. These requests shaped the new Claude for Small Business release, according to Anthropic. They came from over 1,000 owners across 10 cities during the spring leg of the Claude SMB Tour.